`prefix_mismatch_behavior`, set explicitly, is one of two remedies for a Claude harness (the code that builds requests) that edits conversation history; the other is fixing the edits. Leaving both undone is risky even when no error has appeared. One request clearing preserved thinking's prefix check promises nothing about the next, and that includes requests moved to a new organization or cloud account. Edits that went unnoticed can start producing 400s.